"Where is the page that shows which sessions look dangerous?" asks an engineer at a translation bureau. Her company plugged its own authorization service into its self-hosted Managed Agents server, and the console has no such page.

She is looking for risk detection, which reviews agent sessions and flags high-risk ones. It is off whenever the server uses your own authorization service, so her setup explains the gap.

Two other configurations also keep risk detection off: a server set up for several tenants, and a server set up to reject calls that carry no workspace. In those two cases the startup log contains `risk_detection.serve stays off`. On Docker Compose, this search confirms it:

```bash
docker compose logs migrate cma-server | grep 'risk_detection.serve stays off'
```